**Q: I came across something called the Scientific Problem Selection skill for Claude. Is it just a brainstorming prompt with a fancy name?**

It covers more than brainstorming. The Scientific Problem Selection skill is a systematic workflow for Claude, based on Fischbach et al., 2024. It guides a scientist from initial ideation through project execution, and its purpose is to help the scientist choose high-impact problems. Idea generation is the opening part of that workflow. Later parts assess risk, select success metrics, fix parameters, and deal with the adversity that projects run into once they are underway. You can add the skill to Claude.ai as an uploaded ZIP file or install it in Claude Code as a plugin.